**Chatty question, sorry! I've got background for my agent that isn't really something the user said. I've been stuffing it into user messages. Does Claude Managed Agents have a better place?**

It does. Send a `system.message` event, which appends system-level context to the session. Claude Managed Agents (beta) has two kinds of events that travel from your application to the agent, and they have different jobs. The `user.*` events, such as `user.message`, start the session and steer it as it progresses. The `system.message` event adds context at the system level. Keep tasks and direction in `user.*` events, and use `system.message` for the system-level material that you want appended.